**Common values for an agent's `tools` field**

The `tools` field, which restricts a Claude Code plugin agent to named tools, has several common values listed in the plugin-dev agent-development skill:

- `["Read", "Grep", "Glob"]` suits read-only analysis.
- `["Read", "Write", "Grep"]` suits code generation.
- `["Read", "Bash", "Grep"]` suits testing.
- `["*"]` gives full access, and so does omitting the field.

`Read` and `Grep` appear in all three restricted sets, and the third tool differs with the task.